# Experiment plan for a Claude API database-migration agent

**Profile.** The agent rewrites SQL queries for a new schema. Thinking and tool calls dominate its Claude API spend, and the eval, which runs each rewritten query against tests, has headroom. One step, scanning the codebase for table references, produces large intermediate output.

**Classifying the bulky context.** The scan is a single self-contained step, which points to a subagent, optionally on a cheaper model. Results building up across a long loop would be a different shape, served by context editing or compaction. One risk needs testing: if the deciding model needs the raw scan output to judge well, the subagent is the wrong lever.

**Capability trades, in order.** Each trial changes one notch and is scored on the eval before the next begins, because all of them exchange capability for cost.

| Order | Trial |
|---|---|
| 1 | Lower `effort` on the current model |
| 2 | Check for a newer model in the same tier |
| 3 | Drop one model tier |
| 4 | Sweep `effort` again on the lower-tier model |

Trial 4 is mandatory whenever trial 3 runs. The setting chosen in trial 1 was measured on a different model and gets measured afresh.

**Recording results.** Every configuration, with or without the subagent, becomes one point with score on one axis and cost per task on the other. A point is dominated when another configuration costs no more, scores no lower, and is better on at least one of the two. The undominated points form the Pareto frontier, and the team selects the cutover configuration from that frontier. The bar for a production cutover is around fifty cases and at least five trials per configuration.